Priya has just taken over Claude administration at a publishing group with three paired Slack workspaces. Her predecessor left a hand-drawn diagram of which settings sit where, and she wants to see the real structure before trusting it.

The Claude Tag admin console already shows it. Claude Tag is Claude working in a team's Slack channels, and its settings attach to scopes. Under Claude's access, the Channels tab lists all of them in a tree with three levels:

1. `Slack`, at the top, is the root for the whole organization.
2. Every paired workspace appears beneath that root.
3. A workspace's channels are listed under that workspace.

Each scope has a page of its own, so Priya can open the root, one of the three workspaces or a single channel and read its settings directly.